The Phase 3 (Risk Analysis) checkpoint in the complete workflow of the scientific-problem-selection skill, part of Anthropic's Bio-Research plugin, asks whether the project's risk profile is acceptable. During this phase each assumption is scored for risk on a 1-5 scale and for time to test. The checkpoint's rule is specific: if assumptions scored risk 5 are more than 2 years out, the user returns to Skill 1, ideation, to reframe the project.